**Numbers that someone will question**

A business journalist is using Claude to gather margin figures for an article on Tesla, Ford and GM. Her editor will ask where each number came from, and a wrong figure would mean a printed correction.

When accuracy is critical in a financial analysis with Claude, request source citations in the prompt. She can ask for automotive revenue and gross margins for Tesla (TSLA), Ford (F) and GM over the last 4 quarters, name the data source she wants, such as Daloopa, the integration focused on SEC filings and fundamentals, and finish with "include source citations for each figure." Working step by step also helps here, because she can verify the retrieved data before Claude uses it in any calculations.